**What are "selectors" in SPIRE, and how do I choose them for a service that calls Claude?**

*First week with SPIFFE, so go easy.*

A SPIRE registration entry maps a workload's runtime selectors to a SPIFFE ID, and every workload that reaches the Claude API via Workload Identity Federation needs such an entry. The right selectors depend on where the workload runs.

A Kubernetes pod is typically identified by its namespace and Kubernetes service account:

```bash
-selector k8s:ns:inference -selector k8s:sa:worker
```

Outside Kubernetes, workloads use host-level selectors, for example `unix:uid:1000`. A `unix:path` selector exists too, with one condition: the SPIRE Agent's unix workload attestor configuration must contain `discover_workload_path = true`.